Java teams building on Claude Managed Agents (beta) add the SDK as a build dependency, and the syntax depends on whether the build tool is Gradle or Maven. With Gradle, one line covers it:

```kotlin
implementation("com.anthropic:anthropic-java:3.27.0")
```

Maven splits those coordinates into separate elements of a `<dependency>` block, with `com.anthropic` as the groupId, `anthropic-java` as the artifactId and `3.27.0` as the version. Either form brings in the Anthropic Java SDK.